`onMixedAudioRawDataReceived(AudioRawData *data)` is a Zoom Meeting SDK callback on `IZoomSDKAudioRawDataDelegate` that delivers the mixed audio of all participants. According to the meeting-bots guide in the partner-built Zoom plugin (anthropics/knowledge-work-plugins), the format is 16-bit PCM, mono, at 16kHz or 32kHz. The guide's example forwards the buffer, its length and the sample rate to a transcription service.

```cpp
void onMixedAudioRawDataReceived(AudioRawData *data) override {
    transcriptionService.process(
        data->GetBuffer(), 
        data->GetBufferLen(),
        data->GetSampleRate()
    );
}
```